**How many screens does an Enterprise key swap involve?**

**Q:** I have to book time with our primary owner to replace an admin key for our one Claude Enterprise organization. Which pages will they need to visit?

**A:** They need only one page, visited twice. For an Enterprise Admin API key that serves a single organization, both ends of the replacement happen on the API settings page in claude.ai, found as **API** under **Organization settings** (https://claude.ai/admin-settings/api-access).

On the first visit, your primary owner goes to the **Keys** section, clicks **Create key**, names the key and selects its scopes. You then switch your program to the new key and check that its calls succeed. On the second visit, they delete the old key on that same page.